Each quarter, someone at a regional water utility pastes two spreadsheets together: one of office staff who chat with Claude, one of engineers who run API workloads. A developer is asked to replace the pasting with a script and expects to write two integrations.

One is enough when both groups sit in the same Claude Enterprise tenant. A tenant has a single parent organization, the top-level container that centralizes identity. Linked under it are two kinds of organization: claude.ai organizations, where users chat and store content, and Claude Console organizations, where users manage Claude API workloads.

The Compliance API's directory endpoints return organizations, users, roles and groups, and for a key that covers the parent organization they draw on every linked organization of either kind. The script needs a Compliance Access Key with the relevant scope that covers the parent, and both populations then arrive through the same endpoints.